Two arguments broke out in Leila's Model Context Protocol (MCP) group in the same week. One is about which of two designs is better. The other is about whether the topic belongs to the group at all.

MCP's operating rules route them differently. Technical and design disagreements within a group's scope are resolved inside the group before Core Maintainers are involved. A working group uses its decision steps of lazy consensus, formal vote and escalation, while an interest group's Facilitator seeks rough consensus. The design argument stays in the group.

The second is a scope dispute, meaning a question of whether a topic falls within the charter, and it should be escalated directly to Core Maintainers. So should authority disputes (whether the group may decide a matter), cross-group conflicts, Code of Conduct or behavioral concerns, and membership or participation disputes.